Support staff at a parking-permit service want a clickable link in the log for every agent run, so that an engineer can open it and see what happened. So far the Rust service logs only the bare ID. The team's API key belongs to a workspace they made for this product.

Each Claude Managed Agents session has a trace page at `https://platform.claude.com/workspaces/default/agents/sessions/{session_id}`. The `default` segment is right only when the API key is in the Default workspace. For this team it must be replaced with their workspace ID.

With the Anthropic Rust SDK's beta session call, the link is printed right after creation, where `workspace_id` is a value the team stores:

```rust
let session = client.beta().sessions().create(params).await?;
println!(
    "Trace: https://platform.claude.com/workspaces/{}/agents/sessions/{}",
    workspace_id, session.id
);
```

A team whose key is in the Default workspace leaves the word `default` in the URL.